**Q: How does Claude get through a very long web page in the TypeScript Agent SDK? I see an `offset` in its fetch calls. Is that a line number?**

It counts characters, not lines. The `WebFetch` tool fetches content from a URL and processes it with an AI model, and `WebFetchInput` requires both `url` and `prompt`. The optional `offset` is the number of characters to skip from the start of the page. Claude sets it to keep reading a long page.

```json
{
  "url": "https://example.com/long-guide",
  "prompt": "List the configuration steps",
  "offset": 20000
}
```

The `offset` field requires Agent SDK v0.3.290 or later.